Months after his company began using Claude on pull requests, Kwame's team created two new services, and neither gets any feedback. As a Claude Ship admin, he wants to include them.

Claude Code Review accepts more repositories after setup. Kwame opens **Organization settings > Claude Ship** on claude.ai and clicks **Add** above the **Repositories** table. In the **Add a repository** dialog he selects both services and clicks the button that adds them, which reads **Add 2 repositories** with two selected. His connected GitHub account needs write access to each. If a **Connect GitHub** dialog opens first, connecting ends with **Add a repository** open.

An organization adding its first repositories sees one more dialog, **Choose what Claude does on these repositories**. There the admin leaves **Code review** selected, clears **Steward** if possible unless PR Steward is wanted, and clicks **Turn on** or **Done**. Code Review is on afterward with either label.